A Claude Enterprise project that serves two clients cannot divide its spend between two `client_matter` values, because each tag carries one value per project. It can hold different categories side by side, such as a `cost_center` and a `client_matter`, up to 16 in all. Capping spend for a code, renaming a tag or value, and splitting spend across tags are all outside what project tags support.